The office network of an architecture firm blocks all outgoing traffic unless a rule allows it. A developer exposing the firm's project-files MCP server to Claude must fill in a firewall request with exact destinations, and say who runs the remote end.

For MCP tunnels on Claude Platform, in research preview, the destination is the tunnel edge: the Cloudflare edge servers that cloudflared, the connector container inside the firm's network, dials out to. The egress rule needs these values:

- IP ranges: `198.41.192.0/19` and `2606:4700:a0::/44`
- Port: 7844, TCP and UDP

Responsibility for the remote end is split. Anthropic provisions and controls the tunnel that runs over those servers, and Cloudflare operates the underlying network.